**`workflow_run` status events form no fixed sequence**

The `workflow_run` status events of Claude Managed Agents (beta) describe a dynamic workflow run's state, and their order varies. A run may pause and resume several times, so `status_running` and `workflow_run.status_idle` alternate. If a model request already in flight starts a run during a budget pause, that run's first status event might be `workflow_run.status_idle`. A run that ends while paused goes straight to `status_ended` with no `status_running` in between, which means its end also closes the pause.